Inside a large shared repository, Gabriel owns one internal library. He wants a guide for Claude that covers only his piece: how to import it, what it exposes and what it relies on.

The Package/Module template of the claude-md-improver skill, part of Anthropic's claude-md-management plugin, is written for packages within a monorepo (a repository containing several packages) or for distinct modules. This CLAUDE.md, a project memory file for Claude, opens with the package name and purpose, followed by Usage, Key Exports, Dependencies and Notes:

````markdown
# <Package Name>

<Purpose of this package>

## Usage

```
<import/usage example>
```

## Key Exports

- `<export>` - <purpose>

## Dependencies

- `<dependency>` - <why needed>

## Notes

- <important note>
````

Gabriel puts an import or usage example under Usage and lists each key export with its purpose. Every dependency gets a short reason for why it is needed, and anything else important goes under Notes.